**While replaying history for a multi-turn Claude Managed Agents session, an old idle event makes my client think it's finished. How do I tell whether the latest turn is over?**

Keep a flag that later events can undo, as Anthropic's TypeScript reference custom tool loop does. `session.status_idle` sets `done` only when the stop reason isn't `requires_action`. New activity flips it back to false.

```typescript
case "session.status_idle":
  done = event.stop_reason.type !== "requires_action";
  if (done) calls.clear();
  break;
case "session.status_running":
case "user.message":
case "user.define_outcome":
  done = false;
  break;
case "session.status_terminated":
case "session.deleted":
  calls.clear();
  break;
```

`calls` holds pending tool calls. It is emptied when a turn finishes, and also when the session is terminated or deleted. Check `done` after the full history has been replayed.